Leading `thinking` blocks can appear in any Claude Sonnet 5.6 response from the Messages API, and three checks make code ready for them. First, read content blocks by `type`, because `content[0].text` breaks when a `thinking` block comes first. Second, in tool-use loops, pass each `thinking` block back unchanged, even an empty one. Third, look at the stop reason, which can be `"max_tokens"` before any text appears. This Python SDK snippet covers the first and third checks:

```python
print(f"Stop reason: {response.stop_reason}")
for block in response.content:
    if block.type == "text":
        print(block.text)
```